Right after accepting the terms, an admin may open the Claude Console and see no sign that Enterprise Frontier Safeguards (EFS) is available. Reloading after a few minutes is the first thing to try, with the organization that handles customer traffic selected. The page to watch is Programs, at platform.claude.com/settings/programs. Access is confirmed once the **Enterprise Frontier Safeguards** entry there displays a **Configure** button.